**Allowed email domain on Claude Team and Enterprise plans**

The allowed email domain for team members in a Claude Team or Enterprise plan organization is the domain that was used to create that organization. If the organization was created with an address at example.com, then example.com is the allowed domain. Owners of organizations that are not using domain capture can add further domains after the account is created.